A connector tool that only reads data can still require per-task approval in Claude Cowork. The exemption for read-only tools depends on the connector's own read-only annotation, and most custom connectors supply no annotations, which leaves all of their tools gated. The gate in question is **Allow "Always allow" for connector tools**, an off-by-default setting in **Organization settings > Capabilities** for Team and Enterprise organizations whose members see Chat and Cowork as separate options.